**Questions and answers: Claude Tag in Slack, as of the Claude Code 2.1.300 changelog**

The changelog for Claude Code 2.1.300 lists several entries under the label Claude Tag that change how Claude in Slack works.

*Can Claude answer in a channel shared with another organization?*
It can, once permitted. Such channels are called Slack Connect channels, and support for them is off by default. An Owner or a Claude Tag admin can let Claude in Slack answer in them.

*What happens to a channel's access bundles when it becomes a Slack Connect channel?*
Access bundles that an admin attached to the channel keep applying after the change. The admin does not need to remove them and attach them again.

*How does Claude handle a connector action that needs someone's approval?*
With this release, Claude asks instead of refusing. The person whose approval is needed gets a card in the Slack thread with two choices, Allow once and Deny.

*Do other people in the thread see that card?*
They do not. The card is private, and everyone else sees only that Claude is waiting on that person.

*Does Claude in Slack work with voice clips?*
Support for Slack voice clips was added in the same changelog entry. Claude reads Slack's transcript of a clip, and this depends on Slack having a transcript for it.